The shell on a comic-book archive's build machine exports `ANTHROPIC_API_KEY` for an older tagging job. A developer there needs the token from his browser login for a separate raw HTTP test against the Claude API, and he assumes that he must clear the key first and sign in again in case yesterday's token has gone stale.

Neither step is needed just to print the token. In `ant`, Anthropic's command-line tool, a profile is a saved login, and this command always reads the named profile or the active one:

```sh
ant auth print-credentials --access-token
```

A set `ANTHROPIC_API_KEY` doesn't override credential printing. The command also refreshes the short-lived OAuth token, if that is needed, before it prints. The flag matters: without it, the output is the full credentials JSON instead of a token.